A connection to mcp.convertfile.io is one of the two things included in a file-conversion plugin in the Claude marketplace, and a component called convertfile-conversions is the other. Both ship inside the plugin named Convertfile, whose "What's included" list shows those two entries, the connection itself also being labeled Convertfile.